A corporate development associate has a long list of companies his employer might buy and spends most of his hours writing first drafts about each one. Anthropic's corporate development and investor relations (IR) team approaches this with Claude Cowork, according to Alice Fong's May 2026 article on Anthropic's finance organization. The team produces screening reports for three to four acquisition targets a day, built from notes and public data, and these are then rolled up into memos in minutes. Fong says the result is that the team spends its time on judgment and making the call instead of on the first draft.